**In a Go codebase using Managed Agents, at which points does the Anthropic SDK create OpenTelemetry spans for tool execution?**

*Experienced with OTel. I'm mapping coverage before adding spans of my own.*

There are two points, and the Python and TypeScript SDKs share them with Go. The first is the session tool runner, where each tool it runs is traced. The second is the environment worker in a self-hosted sandbox (one where your sandbox runs the tools). The worker emits a span per tool and per request, grouped under one `anthropic.environment.work` span for each work item.

Worker spans need SDK tracing set up in the worker's process, plus network access from the sandbox to your observability platform or OpenTelemetry Collector. Tools that the API runs are covered by API tracing.